A solo in-house lawyer at a software company has three lists on his desk: issues flagged in a review, the licenses of the open-source (OSS) packages the product uses, and contracts coming up for renewal. He is unsure which kind of graph suits each.

The dashboard template in Anthropic's claude-for-legal repository offers three chart types and matches each to its uses:

- **Risk distribution** (bar) shows counts by severity. It is for findings, issues and flags.
- **Category breakdown** (pie or stacked bar) shows counts by type. It is for OSS licenses, contract types and matter categories.
- **Timeline** (Gantt-lite or sorted table) shows dates in order. It is for renewal registers, deadline trackers and closing checklists.

His flagged issues call for a risk distribution, his licenses for a category breakdown, and his renewals for a timeline. Any single dashboard holds two charts at most.